**The honest replay can produce the first finding**

The honest replay in the self-test of `drop_block_probe.py`, a Python probe for the Claude API, resends a freshly minted `thinking` block with no change to the conversation. Under preserved thinking, which invalidates blocks whose earlier history was edited, it should lose nothing. A reported drop therefore points to an intermediary that rewrote the history in transit: a proxy, an SDK middleware or a serializer. Stop there and record it as finding number one of the migration, along with both replay responses.